Two engineers on a library catalog assistant file separate bugs. The first says that Claude's book recommendations arrive as prose which the web page cannot lay out. The second says that calls to the catalog search tool sometimes carry inputs that the search code rejects. They wonder whether one setting fixes both.

Both bugs fall under structured outputs on Claude Platform, but each needs a different one of its two features:

- **JSON outputs** set the format of Claude's response. The schema goes in `output_config.format`, which suits the recommendations.
- **Strict tool use** guarantees schema validation on tool names and inputs. It is turned on with `strict: true` on a tool, which suits the catalog search.

On a supported model such as `claude-sonnet-5-6`, the team can adopt either feature alone or put both in the same request. Claude 5.5 and earlier models have separate structured outputs guidance.